**Q: Our key was created for all of our parent organization's linked organizations. How do I get Terraform to read a plugin marketplace in one of the children?**

Set `organization_id` on the Anthropic Terraform provider's `anthropic_beta_plugin_marketplace` data source. For a `read:org_audit` or `read:compliance_org_data` key created for all of a parent organization's linked organizations, this argument names a child organization of that parent to read instead of the organization the key was created in.

```hcl
data "anthropic_beta_plugin_marketplace" "child" {
  marketplace_id  = "marketplace_..."
  organization_id = "org_..." # or the child's UUID
}
```

Two formats are accepted: the child organization's UUID or its `org_`-prefixed ID. A value that is neither returns a 400.